Ingrid, Primary Owner of a catering company's Claude Team plan, just switched on the option that lets staff download their own chats. To test it, she opened Settings > Privacy, found no button, and suspected the change had failed.

The missing button doesn't mean the setting failed. Primary Owners don't see the personal "Export data" button, even when "Allow members to export their own data" is turned on. To check the setting, Ingrid can ask a member to look in Settings > Privacy in Claude on the web or Claude Desktop. For her own needs, she exports the whole organization's data instead, from Organization settings > Data and privacy with the "Export Data" button, and then receives a download link by email.